**Q: How should I store an eval's expected answers? One file per test?**

A single file works, with one record per case (an input together with its expected answer). Each record holds the case's id, its category, and the expected answer for each field.

Claude Academy's Introduction to Evals course uses this layout for Meridian, a fictional engineering consultancy. Meridian keeps its labeled set, meaning cases whose expected answers a person has written down, in `golden.json`. The category is `typical`, `multi_project`, or `missing_risk`, the last being reports with no risk section. Each record carries expected answers for the three fields that Meridian's prompt extracts from a project report: `project_id`, `schedule_status`, and `top_risk`.